**A plugin's server shows as misconfigured after an upgrade**

Nadia publishes a Claude Code plugin whose server needs a key that each user supplies. Her header-generating command inserted that key directly. It worked on older installs, but users on newer versions report the server as misconfigured.

The command is a `headersHelper`, which generates headers for a Model Context Protocol (MCP) server. A plugin-provided helper can't reference the plugin's `${user_config.*}` values, because the command runs through a shell. Claude Code reports the server as misconfigured with an error and doesn't substitute the value. Before v2.1.207, `headersHelper` did substitute `${user_config.*}` values, which explains the older installs.

Nadia has two fixes to choose from:

- Put `${user_config.KEY}` in the server's `headers` field, which isn't shell-parsed.
- Have the helper script read the value from a config file.